**Forum Q&A: what is visible to us after getting Enterprise Frontier Safeguards?**

**Question.** My Claude Console organization just got Enterprise Frontier Safeguards (EFS), the beta offering on Claude Platform. I understand that copies of API traffic may be kept and that some things get recorded. Can my team read those copies, and can we switch the recording off?

**Answer.** Three separate mechanisms are involved.

*Copies of requests and responses.* A workspace configured to retain data may keep them, but being kept doesn't make them readable. Your team can read a copy in two situations only: you connected **Safety Case and Transcript storage**, or Anthropic flagged that copy for your review.

*The Compliance API.* It records activity in your organization, and in a Console organization with EFS you have no way to turn it off yourself. If your organization has a parent organization, the Compliance API doesn't spread upward to the parent or sideways to the other organizations under it.

*Access Transparency.* This one records access by Anthropic personnel to the data that it covers. It is enabled workspace by workspace. On Claude Platform, and on Claude Models on Google Cloud (Anthropic managed), any of three actions enables it for a workspace: turning on EFS, attaching a customer-managed key, or turning off Anthropic Human Review. After that it can't be disabled.

For your two questions, then: reading a copy depends on connected storage or a flag from Anthropic, and neither recording feature has an off switch that you control.